**Q: My understanding is that you register a hook in `hooks.json` first and test it afterwards. Is that the order plugin-dev recommends?**

Not quite. In the typical workflow from the plugin-dev hook-development scripts README, the script is linted and tested alone before it goes into `hooks.json`. The seven steps are: write the hook script, lint it, create test input, test the hook, add it to `hooks/hooks.json`, validate the configuration, and test in Claude Code.

```bash
vim my-plugin/scripts/my-hook.sh
./hook-linter.sh my-plugin/scripts/my-hook.sh
./test-hook.sh --create-sample PreToolUse > test-input.json
./test-hook.sh -v my-plugin/scripts/my-hook.sh test-input.json
# Edit my-plugin/hooks/hooks.json
./validate-hook-schema.sh my-plugin/hooks/hooks.json
claude --debug
```

The generated `test-input.json` can be edited as needed before the test step. Registration is step five, and `claude --debug` comes last.